**I'm fixing risk detection on a self-hosted Managed Agents stack on Docker Compose. My usual shell exports proxy settings and a few `ANTHROPIC_` variables. That's harmless when I bring the stack up, right?**

Don't use that shell for it. Run `docker compose up` only in a terminal where none of these are set:

- Variables that start with `ANTHROPIC_`
- Variables that start with `CMA_`
- Variables that start with `SSL_CERT_`
- Proxy variables

There's a second condition: point Compose at the same files as before. If the stack was started with a `COMPOSE_FILE` value, use that same value. If it was started with `-f` options, pass the same options again.